**`code_execution_20260521`**

`code_execution_20260521` is a version of the code execution server tool on the Messages API. Its tool prompt discloses the sandbox's wall-clock limit for each cell, meaning each block of code that Claude runs. Knowing the limit, Claude splits long-running searches into shorter cells instead of writing one large loop that times out. The June 25, 2026 Claude Cookbook agentic search harness uses it with `claude-sonnet-5-5`, declared in Python as:

```python
{"type": "code_execution_20260521", "name": "code_execution"}
```